Amara, a QA engineer at a career-coaching startup, is writing tests for the endpoint that hands out video join tokens. She needs to know which requests it should reject and how long a token stays valid.

Her team copied the example route from the Zoom plugin's `ui-toolkit/web` skill, which covers the Zoom Video SDK UI Toolkit. That route is a `POST` handler that reads `sessionName`, `role` and `userName` from the request:

```typescript
const { sessionName, role, userName } = await request.json();

if (!sessionName || role === undefined) {
  return NextResponse.json({ error: 'Missing params' }, { status: 400 });
}

const iat = Math.floor(Date.now() / 1000);
const exp = iat + 60 * 60 * 2; // 2 hours
```

A missing `sessionName` or an undefined `role` produces a 400 "Missing params" error. A `role` of 0, meaning participant, passes the check, and `userName` is not checked. The issue time `iat` is in seconds, and the expiry `exp` falls two hours later.